When reading a log of Claude Managed Agents webhook payloads, the start of an ID shows what it refers to. A value shaped like `session_01XYZ...` names a session and is found in `data.session_id`. A value shaped like `whe_9d5c1f7e...` names the webhook event, meaning the notification about a state change, and it comes from the `id` field at the top level of the JSON envelope. Event IDs carry the `whe_` prefix.